**`mcp__memory` in `disabledBuiltinTools` during migration**

An `mcp__memory` entry in `disabledBuiltinTools`, kept in the policy or profile, stops Claude from copying memory notes when Claude Desktop migrates from a cloud provider to Claude Enterprise. If a bootstrap server sends the entry, copy it into the policy or profile. Claude also skips memory migration on a computer whose Claude Code managed settings set `autoMemoryEnabled` to `false`. Both methods require Claude Desktop 20.24353.0 or later. To migrate memory instead, remove the entry and have users restart Claude (third-party), the app on the cloud provider, before the configuration change.